**Two workspaces, two refusals when enabling Enterprise Frontier Safeguards**

*Tried to turn on EFS for our customers' traffic: refused. Tried only turning off Anthropic Human Review instead: also refused. What blocks these changes?*

Both changes share the same two blockers, so switching from one to the other won't get around them.

1. **The Compliance API is off.** Anthropic refuses to turn on Enterprise Frontier Safeguards (EFS) or turn off Anthropic Human Review on a workspace in that state. Turn on the Compliance API and try again.
2. **The workspace is the Default Workspace.** Anthropic refuses both changes there too. The fix is to use a workspace other than the Default Workspace.

Check each refused workspace against both conditions, because fixing one still leaves the other in force.